A developer building an MCP client over Streamable HTTP cannot skip header mirroring on the grounds that servers treat it as optional. Whenever a server has designated tool parameters for mirroring, the client is required to send those values as HTTP headers. A stdio client, or one on another non-Streamable-HTTP transport, is free to disregard the designation completely. The annotation in question is `x-mcp-header`, and these obligations were set by Model Context Protocol proposal SEP-2243, created 2026-02-04 and now Final, whose text does not track later protocol changes.